A public URL whose port differs from the sign-in URL's port has a different origin, since an origin consists of scheme, host, and port. That matters for OAuth through an MCP tunnel in Claude Enterprise, where Claude delivers client credentials and the token exchange only to approved addresses. An address qualifies if it sits under `tunnel.anthropic.com`, or if it is a public `https://` URL, reachable by Claude, on the origin of **Authorization endpoint**. This limit governs the **Token endpoint** and **Registration endpoint** fields of the connector setting named **Tunnel OAuth configuration**.